**There's an "auto" entry in my Claude model picker now. What does it do, and can our admin choose which models it uses?**

That entry is Auto, the model router in the unified Claude experience, currently in beta for Enterprise plan organizations. Start a new chat with it selected, and Claude reads your first message, then sets both the model and the effort level for the conversation.

It has three models to choose from: Haiku 5.5, Sonnet 5.5, and Opus 5.5. Your admin can't add or remove models from that list, because the set isn't configurable. The set itself may change over time.